**Worked example: retiring a Docker Compose MCP tunnel in Claude Enterprise**

A team runs its Claude Enterprise MCP tunnel from a single host with Docker Compose. They no longer need it, no compromise is suspected, and no other cluster or host will carry on serving it. Either of those conditions would have sent them to a different procedure (compromise response, or removing one cluster or host), so the standard removal applies.

After an Owner has removed the connectors in claude.ai, the operator changes into the install's deployment directory, where Compose commands run, and stops the tunnel client and removes the containers:

```bash
docker compose stop tunnel-client && docker compose down
```

The host's schedule has a daily renewal for this install, so the operator removes it. Next, `docker compose ls -a` reveals a second project started from the same directory. The stop command has to be repeated for it, with `-p <name>` placed after each of the two `docker compose` invocations:

```bash
docker compose -p <name> stop tunnel-client && docker compose -p <name> down
```

Now the Owner opens the tunnel's page. Since archiving leaves tokens unrevoked, the Owner first goes through **Connect tokens** and **Setup tokens**, picking **Revoke** from each token's three-dot menu, and only then archives the tunnel.

Last comes the credential cleanup, which keeps a future install from using the same certificate authority (CA). The operator deletes `data/` and spells out its full path, which protects other directories named `data`:

```bash
sudo rm -r /path/to/mcp-tunnel/data
```

No install uses the CA now, so the team deletes its backup of the credentials as well.